**Questions an engineering manager might ask about Claude Code**

The answers come from Kashyap Coimbatore Murali's Claude Code ROI guide, in the anthropics/claude-code-monitoring-guide repository.

**What kind of work happens in Claude Code?**
Mostly automation, according to Anthropic's research on software development impact, which the guide cites. The share of automation tasks was 79% of conversations in Claude Code and 49% on Claude.ai. Feedback loop interactions (iterative development and debugging) were 35.8%, and directive conversations (direct task completion) were 43.8%.

**Which languages came up most?**
That research put JavaScript/TypeScript first at 31% of queries, HTML/CSS second at 28% and Python third at 14%.

**What do the subscriptions cost?**
The guide lists $20/month for Claude Pro, which has 1x usage limits and suits individual developers who want predictable cost. It lists $100/month for Claude Max 5x, aimed at heavy users with 50-200 Claude Code prompts per 5 hours. Claude Max 20x is $200/month, aimed at power users with 200-800 prompts in the same 5-hour span. The guide adds that annual discounts may be available for subscription plans.

**Why pick a Max subscription over paying per token through the API?**
For regular Claude Code usage, the guide finds Max often more predictable than API costs. API optimizations such as prompt caching are outside an individual developer's control, the guide says, and that makes subscriptions simpler for daily development work.

**What if Claude Code hangs while we set up telemetry?**
A clean installation of Claude Code may be required. For common issues, the guide sends readers to `troubleshooting.md` in the same repository or to the official Claude Code troubleshooting docs.